**Claude Code message: "is a network path, which cannot be added as a working directory"**

This message appears when you run `/add-dir` with a network path in Claude Code v2.1.257 or later:

```text
\\server\share is a network path, which cannot be added as a working directory. On Windows, map the share to a drive letter and pass it at launch with --add-dir (a drive letter added mid-session does not yet carry remote-read trust).
```

At startup the behavior is quieter. A network path given through `--add-dir` or `permissions.additionalDirectories` is left out, and Claude Code starts without that directory. An interactive session doesn't display the message at startup, because it goes to the debug log.